**Who needs to own what when a company moves to an AI-native SDLC?**

Anthropic's "The path to an AI-native SDLC: where and how to start" (December 17, 2026) lists the owners most organizations need for an AI-native software development lifecycle. An executive sponsor covers engineering, security and assurance. A product owner is responsible for the specs and the intent, which states what to build. The review policy is written by a tech lead. A security lead is involved from the start. Finally, a platform engineer and a release or change manager build and run the approval gates. Assigning these owners is part of Step 1, agreeing on overall targets.